Legacy zero data retention (Legacy ZDR) and HIPAA readiness are among the organization and workspace settings that block browser requests to the Claude API. The block holds even when a request includes `anthropic-dangerous-direct-browser-access: true`, the header the API requires before accepting a request sent directly from a browser. The Claude Console has no setting that overrides it.